**Worked example: one accepted and one refused memory command**

This example follows two commands from the memory tool on the Claude API. The tool lets Claude save notes in files through code that you write.

**Setup.** Each request from a Python agent carries this entry in its tools list, with no input schema and no beta header:

```python
{"type": "memory_20250818", "name": "memory"}
```

**Command one.** During a codebase migration, Claude saves a rule, so its response ends with a `tool_use` block that names the command, the note's path and the text:

```json
{
  "type": "tool_use",
  "id": "toolu_01C4D5E6F7G8H9I0J1K2L3M4",
  "name": "memory",
  "input": {
    "command": "create",
    "path": "/memories/rules.md",
    "file_text": "Leave the payments folder alone. Another team owns it.\n"
  }
}
```

The path points inside the memory folder, so the code writes the file and reports success.

**Command two.** Now suppose a `create` command arrives with the path `/memories/../config/settings.json`. Trace it piece by piece. It begins in `/memories`, the `..` moves up one folder, and the remainder reaches `config/settings.json`, which was never a note. Leaving a folder this way is called path traversal. A path like `/memories/../../secrets.env` does the same thing over two levels. Code that follows such paths lets Claude read, change or delete your other files.

The code refuses the command and writes nothing. It answers with a `tool_result` block that has `is_error` set to true, and the error text names only `/memories/../config/settings.json`, the path that Claude sent. The real location of your files never enters the conversation.

The same check belongs ahead of every read, write and delete. A `rename` command carries two paths, and both need it.